When Dmitri loops over the file names his server returned, his Python program prints one character per line. The names arrived as JSON text, and his code is treating them as an ordinary string. Other replies from the same server really are plain text, so he cannot parse everything as JSON.

Dmitri is reading Model Context Protocol (MCP) resources, data that a server exposes for inclusion in prompts to Claude. His MCP client's `read_resource` function should parse by MIME type, the content label that comes with each resource:

```python
resource = result.contents[0]

if isinstance(resource, types.TextResourceContents):
    if resource.mimeType == "application/json":
        return json.loads(resource.text)

    return resource.text
```

Text resources marked `application/json` are parsed into Python objects through `json.loads`. Plain text resources are returned as strings. The file names now come back in a form he can iterate over.